# For end customers: holding your own EFS bucket when a vendor serves Claude on Amazon Bedrock

Your vendor is a platform that serves Claude through Amazon Bedrock and offers Enterprise Frontier Safeguards (EFS), which keeps retained prompts and responses in customer-controlled storage. If you are eligible and will hold the S3 bucket and KMS key, you create them and you review Safety Cases. Four points affect your teams.

**You need two details from the vendor.** Follow AWS's bucket and key instructions, using the Region in which the vendor will create your Bedrock project. Set `aws:SourceAccount` in the bucket policy and the key policy to the vendor's AWS account ID. Your own account ID is the wrong value there.

**Two hardening settings break delivery.** Leave off an Object Lock default retention, and leave off any bucket policy that denies uploads without an encryption header. AWS will accept a bucket with either one, so acceptance proves nothing about them, and deliveries will fail afterward.

**Alerts are yours to configure.** Add S3 event notifications for `review-cases/` and `review-notices/`, so that a Safety Case cannot go unnoticed.

**Your transcripts are partial.** They exclude the vendor's system prompt and tool definitions. The vendor should therefore not place your users' content in its system prompt, where your reviewers can't see it. Ask how the product handles text that your staff submit.

The vendor's AWS role also needs a limited grant from you before it can save the bucket on your project: `s3:GetObject` and `s3:PutObject` only on `amazon-bedrock-retention-storage-validation/*`, with `kms:GenerateDataKey` and `kms:Decrypt` on the key.